The Anthropic VC Partner Program is intended for venture capital (VC) firms that invest in AI-native startups across stages. Anthropic's description of who should apply also covers the firm's portfolio, the set of companies it has backed: those companies are either already building on Claude or eager to adopt it.